The research staff at a market analysis company keep asking their operations manager, Hana, for the same thing: they want Claude to work with websites during their longer assignments. The company is on a Claude Enterprise plan, and Hana is the one expected to get things ready for the group.

What she needs is browser use in Claude Cowork, the product for collaborating with Claude on shared workspaces and long-running tasks. Browser use in Cowork can be set up for Team and Enterprise plans, so her company's plan qualifies. Two Claude Help Center articles are relevant. "Set up browser use in Claude Cowork for Team and Enterprise plans" covers setup on those plans, and "Use the built-in browser in Claude Cowork" is the one to pass along to the researchers.